**What the MCP Inspector's CLI and TUI callback listener accepts**

The OAuth callback listener used by the MCP Inspector CLI and TUI acts only on the flow in progress. It ignores three kinds of request: a callback whose `state` parameter belongs to another flow, a repeat callback, and a request to the wrong path. In those cases the browser gets a page saying that sign-in has not finished, rather than a page claiming it did.